**Cached and per-request prompt parts in the commerce-agents shopping agent**

The shopping agent in anthropics/commerce-agents, Anthropic's repository of Claude-based commerce agents, separates what is cached from what is assembled anew on every request. The per-request context is also fenced, and it comes from `build_dynamic_context`. The cached system portion comes from `build_static_system`. Both are found in the `shopping_agent` package under `shopping-agent/core`, in the module named `prompt.py`.